The RT (Request Tracker) MCP server is a Claude marketplace plugin with four tools for creating and changing tickets in a live RT instance:

```
create_ticket
update_ticket
add_comment
add_reply
```

The first two match the plugin's support for creating and updating tickets, which extends to custom fields, custom roles, links, and date fields. The last two match its support for adding comments and replies, with a separate tool for each.